Lena freelances for several clients, and one client's API key is still set in her shell. She is signed in to claude.ai with her own studio's account, so she is puzzled when Claude Code denies her a remote session and mentions the key:

```text
Cloud sessions are disabled by your organization's policy. This session is using ANTHROPIC_API_KEY, so Claude Code checked the policy for the organization that key belongs to. Cloud sessions use your claude.ai login.
```

When the denial names a credential the session is using and ends with that last sentence, Claude Code checked the cloud-session policy of the organization that issued the credential. That organization can differ from the one her claude.ai login belongs to. Here the refusal reflects the client's policy, so asking her studio's admin would be aiming at the wrong organization. This wording appears from v2.1.296.